**Practice problems: web tools and schedules on self-hosted Claude Managed Agents**

The server's `web_tools` settings decide whether agents may use tools such as `web_search` and `web_fetch`, and set limits on what agents can read. A scheduled deployment starts sessions on a schedule and records its runs.

**Problem 1.** Saving an agent returns `400`, and the message ends with `web_search is turned off`. The agent never needs to search.
*Answer:* Set `"enabled": false` in the agent's entry for that tool. An agent that does need search calls for turning on web tools on the server. Until agent and settings agree, starting a session with the agent also returns `400`.

**Problem 2.** The `400` message names a domain that isn't allowed.
*Answer:* The agent exceeds the server's limits on what agents can read. Update the agent to stay within them. A message that names a maximum content size has the same cause and fix.

**Problem 3.** In a running session, `web_fetch` reports `url_not_in_prior_context`.
*Answer:* The tool fetches URLs only from certain sources. Have the client send the URL in a user message. Should the fetch still fail, see whether the page redirects to another site, and if so send the final URL.

**Problem 4.** Three scheduled deployments stopped starting sessions, and each has an error in its runs. One is paused, one archived, one active.
*Answer:* The paused one needs its creator to fix the error and unpause it. The archived one is replaced by a new scheduled deployment with an active agent. The active one keeps its schedule, but each run fails until the reported error is fixed.